**Q: A colleague wants to warm Claude's prompt cache ahead of every request in our product, even the one-line prompts. Does cache warming pay off everywhere?**

Not equally. Speculative prompt caching, the Claude Cookbook pattern of sending a 1-token Claude API request to fill the cache while a user types, is most effective when two things hold: the context is large (more than 1000 tokens) and it is reused across queries. A one-line prompt falls short of that size. A good fit looks like the Cookbook's own demo, in which a user asks questions about SQLite's b-tree implementation, roughly 150k tokens of source code. Point the warming at features of that kind, where a person interacts with the same big body of text or code.